Suppose a contributor edits the instructions in `SKILL.md` and updates a script bundled with the same Agent Skill. The organization wants a colleague to review the change, a record of what was altered, and a way to undo it later. A pull request handles the review, tracked history supplies the record, and rollback covers the undo. All three come from storing Skill directories in Git, where one Skill directory, with its `SKILL.md` and bundled files, corresponds to one Git-tracked folder.